**SSH to Ubuntu in WSL from Claude Science**

SSH is an alternative to remote control for connecting Claude Science to Ubuntu in Windows Subsystem for Linux (WSL 2). In the Ubuntu terminal, install and start the SSH server, then get Ubuntu's address:

```bash
sudo apt install openssh-server bubblewrap
sudo service ssh start
hostname -I
```

In the Claude desktop app's SSH connection steps, enter your Ubuntu username and that address as `username@address` for the SSH host. Select **Trust and connect**, then enter your Ubuntu password. Shell commands over SSH have no sandbox, and they can change your Windows files too.